Querying its records, a grant-writing software vendor finds that its customers were approved against five different editions of Anthropic's file of qualifying companies, and one edition is no longer accepted. A developer wonders whether those approvals have gone stale.

They haven't. The file is the eligibility list for zero data retention (ZDR) on Claude Platform, and it is versioned. Each time Anthropic adds or removes companies, the result is a new version with its own `elst_` ID. Anthropic can also retire a version.

Marks already set on user profiles, under `efs_edc_20261119` in `policy_attestations`, aren't changed by a new version or by a retirement, so the vendor has nothing to resend. Versions matter for customers who aren't marked yet: those are matched using the new file, and marking someone with a retired version's ID returns a `400` error.